**Q: Do I need PagerDuty and Confluence to follow the Site Reliability Agent recipe in the Claude Cookbooks? I assumed they were required.**

They are optional. In recipe 03 of the `claude_agent_sdk` folder in anthropics/claude-cookbooks, PagerDuty and Confluence are production extensions, added through conditional MCP tool registration. MCP is the Model Context Protocol, which connects agents to external systems. The recipe's main tooling is an MCP tool server, run as a JSON-RPC subprocess, with 12+ tools for metrics, infrastructure, diagnostics and documentation. For monitoring, the agent integrates with Prometheus and uses PromQL queries to look at error rates, latency and DB connections.